Linking an AWS account, Google Cloud project, or Azure subscription involves granting Anthropic access in your cloud so that it can verify the link. You don't have to leave that grant in place, and you can take it away whenever you choose. For instructions, open the account's page in Anthropic's Verification Portal and look under **How to revoke**.